"Couldn't add Claude to some channels. Add Claude from Slack instead." can appear on the **Launch Claude Tag** step of Claude Tag setup. Claude Tag is on at that point, but Claude didn't join every channel you selected. Finish the job from Slack by running this command in each channel that Claude is missing from:

```
/invite @Claude
```